To find out which client households no longer match their intended portfolio mix, an advisor could type: "Show me which households have drifted from their target allocation this quarter." That sentence is the example prompt that the Claude marketplace listing attaches to Portfolio Rebalance Review, a use of the Financial Advisors plugin concerned with reviewing portfolios for rebalancing.